**New to Claude Cowork. How do I give it the facts of my matter so that the memo isn't generic?**

Set a working folder. Put three things in one folder on your machine: the research request, the relevant facts, and a prior memo in your house format. A folder might hold `research-request-and-facts.docx` and `memo-template-house-format.docx`, for example. Then click **+ Add folder** in the Claude desktop app and select that folder. Claude reads from it and writes the finished memo back to it. Because the request and facts are there, the legal research memo applies the law to your situation rather than restating it in the abstract.